A senior associate reviewing a draft outline has one hour and needs to know which statements nobody has confirmed yet, and whether each gap is a fact, a point of law or a missing reference.

The `/deposition-prep` skill, in the litigation-legal plugin of Anthropic's claude-for-legal GitHub repository, uses three inline markers while an outline is built and reviewed:

- `[VERIFY: factual assertion]` flags any fact not confirmed against the record.
- `[UNCERTAIN: legal proposition]` flags any legal point, such as a rule, a deadline or a scope-of-questioning limit, not confirmed against current authority.
- `[CITE NEEDED: specific cite]` flags a record or authority cite that is still pending.

The marker shows what check is outstanding. A `VERIFY` item is compared with the record, an `UNCERTAIN` item with current authority, and a `CITE NEEDED` item still needs its citation supplied.